**MCP tunnels are an Admin API thing, correct? I'm drafting our access design and put tunnel management under admin endpoints.**

That was the earlier layout. On June 22, 2026, the management API for MCP tunnels, a research preview feature, moved off the Admin API and onto the Claude API:

- **Old path:** `/v1/organizations/tunnels` on the Admin API
- **New path:** `/v1/tunnels` on the Claude API

Calls to the new surface used this header:

```
anthropic-beta: mcp-tunnels-2026-06-22
```

They also used the `workspace:manage_tunnels` WIF scope, which is the item your access design needs to list. The previous Admin API surface remained available during a migration window, so existing callers were not cut off on June 22, 2026, but a new design belongs on `/v1/tunnels`.